**Parameters that `x-mcp-header` can annotate**

`x-mcp-header`, the Model Context Protocol (MCP) annotation that mirrors a tool parameter into an HTTP header, is limited to certain properties in specification 2026-07-28. It MUST only be applied to parameters with a primitive type of integer, string or boolean. Type `number` is not permitted. Integer values MUST lie within the safe range for IEEE754 double-precision floating point numbers, −2^53+1 to 2^53−1. The annotated property MUST also be statically reachable from the schema root.

```json
"region": { "type": "string", "x-mcp-header": "Region" }
```